The `cold-start-interview` skill of the employment-legal plugin, in Anthropic's claude-for-legal repository, gives Claude a firm limit when building the jurisdiction table: "Don't invent rules for jurisdictions they didn't name." Where a state has an employee but no memo ever mentioned it, Claude writes a note in place of rules. The skill uses Montana as its example:

```
[Montana: 1 employee, no history — research on first issue]
```